**Q: I came across something called Pyvar Credit Risk while looking for finance tools for Claude. What is it, and how much does it cover?**

Pyvar Credit Risk is a plugin listed in the Claude plugin marketplace on claude.com, where its page carries an "Add to Claude" link. According to its listing, it offers 55 credit-risk functions. The listing summarizes their scope as "PD/LGD/EAD, IRB/SA, XVA full suite, IFRS 9 ECL, CDS, SA-CCR, scoring." In that list, IRB/SA refers to IRB and standardised capital, ECL is expected credit loss, and the XVA suite includes the CVA, DVA and FVA adjustments.